On a Friday afternoon, a site administrator discovers that a box of study drug has gone missing. Her first question is who must hear about it and how fast. Loss of study drug or device is one of the examples of an unanticipated problem in the clinical-trial-protocol skill from Anthropic's anthropics/healthcare repository, and protocol Section 8.4 in that skill sets out three reporting paths.

The sponsor is told within 24 hours. The IRB (institutional review board) receives a report within whatever timeframe that IRB specifies, typically 5-10 days, so she checks her own board's deadline instead of assuming a number. For the FDA, the sponsor determines whether reporting is required. Protocols generated by the skill are preliminary and do not constitute an official FDA or IRB determination or approval.